Intermediate reasoning that never made it into a visible reply can be lost at compaction time, depending on which summarization prompt is in use. Claude Haiku 5.5, Sonnet 5.5, Sonnet 5.6, Opus 5.5, Opus 5.6, Mythos 5.1, Mythos 5.2, Fable 5.1 and Fable 5.2 all summarize just the visible conversation under a custom prompt, so content confined to earlier thinking blocks never reaches the summary. For beta threshold compaction in the Claude Messages API (header `compact-2026-01-12`), the fix is to stay on the default prompt by leaving `instructions` out of the `compact_20260112` edit.